**Q: Qualified Health's Claude screening with the University of Texas System is strictly a cardiology tool and will stay that way, correct?**

No. Cardiology is where the work began, but Anthropic's case study says Qualified Health and the University of Texas System plan to expand their Claude-powered patient screening to five more areas: primary care, vascular, GI (gastrointestinal), rheumatology and neurology. The stated target for that expansion is the end of 2026, and the case study presents it as a plan, not as completed work. Dr. Peter McCaffrey, Chief Digital and AI Officer at the University of Texas Medical Branch, said, "We started in cardiology, but this isn't just a cardiology tool."